**How do I switch on automatic summarizing of long conversations in the Anthropic Python SDK?**

The feature is called compaction, and it is in beta. Call `client.beta.messages.create`, pass the `compact-2026-01-12` beta, and add a `compact_20260112` edit under `context_management`:

```python
import anthropic

client = anthropic.Anthropic()
messages = [{"role": "user", "content": "Help me build a Python web scraper"}]

response = client.beta.messages.create(
    betas=["compact-2026-01-12"],
    model="claude-opus-5-6",
    max_tokens=16000,
    messages=messages,
    context_management={"edits": [{"type": "compact_20260112"}]},
)
```

Watch the spelling: the beta name uses hyphens, while the edit type uses an underscore and an unbroken date. Summarizing starts on the server when input tokens reach the trigger, 150K by default. Supported models are Claude Fable / Mythos 5, 5.1 and 5.2, Opus 4.6+, and Sonnet 4.6+.